A freight-tracking startup writes its backend in Go and wants Claude to investigate delayed shipments. One developer has begun hand-writing HTTP requests and JSON structs, and wonders which module would save that work.

The Anthropic Go SDK covers Claude Platform features such as Claude Managed Agents, reached through beta namespaces like `client.Beta.Agents` and `client.Beta.Sessions`. It installs with one command, and the module path ends in `/v2`:

```bash
go get github.com/anthropics/anthropic-sdk-go/v2
```

Two import paths matter. The root path provides the package named `anthropic`, which has the client constructor and parameter types. The `option` subpackage provides client options such as `option.WithAPIKey`.

```go
import (
    "github.com/anthropics/anthropic-sdk-go/v2"
    "github.com/anthropics/anthropic-sdk-go/v2/option"
)

client := anthropic.NewClient(
    option.WithAPIKey("your-api-key"),
)
```

The `option` import is needed above because a key is passed explicitly. Calling `anthropic.NewClient()` with no arguments reads credentials from the environment and is preferred for local development.